**Q: I assumed the model in the Claude Security plugin types out each patch file itself, the way it would paste a diff into chat. Isn't that how it works?**

No. The patch specification of the Claude Security plugin for Claude Code splits the labor: the model narrates and decides, and a script, `patch_artifacts.py`, writes the files. The stated purpose is that no diff byte and no confidence claim is ever re-typed by a model on its way to the user. Diffs come from what git wrote, and the claims come from the working record, `patches.json`. This design mirrors the plugin's `report-spec.md`, which follows the same division between a model that decides and a script that writes.